**Q: What goes in a SEP's Sponsor field now, the Working Group's name or a person?**

A person. SEP-3398, the Model Context Protocol (MCP) release cycle proposal accepted on 2026-10-14, has the Sponsor field name the Maintainer or Core Maintainer who acts on behalf of the sponsoring group. That individual is responsible for the SEP's status, its labels and implementation tracking.

A qualified Working Group lead may take the role. When the Core Maintainer group is the sponsor, the Core Maintainer it designated fills it. SEP-3398 itself is an example: its Sponsor field lists Kurtis Van Gent, on behalf of the Core Maintainers.